Suppose an administrator needs to manage who belongs to a Claude Platform organization, handle invites and look after keys by script. These are organization management tasks, and they can be carried out from the SDKs or from the CLI. The interface that serves them is the Admin API, which Claude Platform provides for managing an organization.